Sample IDs ended up in the wrong field at a soil-testing lab. Claude Opus 5.5 had asked, in a single turn, to click a text box, type an ID, and press Tab. The click failed, yet the lab's code carried on and typed anyway.

Several calls in one turn form a batch action in the computer use tool (`computer_toolset_20260801`). Claude plans the later steps assuming the earlier ones worked, so the first failure halts the batch. The failed click gets its own error description. The `type` and `key` blocks are not run, but each still receives an answer with `is_error: true` and this exact halt text:

```json
{
  "type": "tool_result",
  "tool_use_id": "toolu_01Sb4g7TkY9wLu3pX6zM8eQc",
  "toolset_name": "computer",
  "content": "Not executed: an earlier computer action in this turn failed.",
  "is_error": true
}
```

The lab's application sends one such block per skipped call, each with that call's ID.